After a year on the Claude API, a language-learning company is weighing a move to Microsoft Foundry or Google Cloud. Its conversation coach depends on finding functions on demand from a catalog of 250, and the lead developer won't accept a destination where that capability is missing or experimental.

The capability is the tool search tool, which lets Claude search a tool catalog and load only what it needs. It is stable on all of these:

- Claude API
- Amazon Bedrock
- Claude Platform on AWS
- Claude Models on Google Cloud (Anthropic managed)
- Claude Models on Google Cloud (Google managed)
- Microsoft Foundry

Both candidates therefore qualify. One caveat matters if AWS joins the shortlist: on Amazon Bedrock's bedrock-runtime, tool search is offered through the InvokeModel API, not the Converse API. The variants `tool_search_tool_regex_20251119` and `tool_search_tool_bm25_20251119` need a Claude 4.5 or later model.